**We're backfilling a long stretch of environment events into our warehouse, and the early rows lack the script hash and the package count. Should I treat those as zero?**

Treat them as unknown. In the `anthropic_cloud` config of Compliance API activities (`GET /v1/compliance/activities`), which describes Anthropic-hosted environments, four fields may be absent on activities recorded before those fields were introduced: `init_script_sha256`, `init_script_size_bytes`, `num_environment_variables` and `num_packages`.

An absent field on an early record doesn't show that the environment had no script, variables or packages. An environment with no init script has its own representation: `init_script_size_bytes` is 0 and `init_script_sha256` is the digest of the empty string. All four fields are typed as optional and nullable, so nullable columns will keep "not recorded" separate from a real zero.